**A transcript that gets shorter from the front**

A session used on and off for months on a Claude Enterprise user's machine does not vanish from the Compliance API in one step. Its earliest activity drops away first, later activity stays, and the record disappears only when nothing in it is still within the retention period. No `status` field marks these stages, because the server tracks no lifecycle status for local sessions. The cause is that retention is applied separately to each captured inference call, the individual Claude API requests that make up the session.